**Q: ip-legal practice profile: YAML?**

No, prose. The cold-start-interview skill in the ip-legal plugin of Anthropic's claude-for-legal repository tells Claude, among its failure modes to avoid: "Don't write YAML in the practice profile." The practice profile, the document describing how your IP practice works, is written as prose with occasional tables.

YAML does appear in the plugin, but in a different file. The portfolio register, which holds your IP registrations, is YAML:

```
~/.claude/plugins/config/claude-for-legal/ip-legal/CLAUDE.md        (profile: prose)
~/.claude/plugins/config/claude-for-legal/ip-legal/portfolio.yaml   (register: YAML)
```

The skill states the split directly: "The portfolio register is YAML; the profile is not."